**`thread_fingerprint_mismatch` (Claude Messages API)**

`thread_fingerprint_mismatch` is an HTTP 400 error code in the Claude Messages API. Certain request fields must stay the same across a Thread's turns, and this code means that such a field differs from the value stored with the Thread. The error message names each field that differs. A caller who wants to keep the Thread going sends the stored values. A caller who wants to change them replays the full conversation with:

```
thread: {"type": "create"}
```